Claude approved Rafael's pull request on Monday, and he expects to push more commits on Wednesday. In between, his lead, Anneke, is retiring Claude's part in sign-offs, and she doesn't want Monday's approval to vouch for Wednesday's code.

Anneke is turning off Claude Approvals, the check that reports who still has to approve a GitHub pull request. Her concern is what the first step of the shutdown handles. Wherever GitHub requires approvals, she turns on GitHub's **Dismiss stale pull request approvals when new commits are pushed** setting. Without it, GitHub can continue to count Claude's approving review after a new push, until someone dismisses that review.

With the setting on, she goes through the remaining steps in order: stop requiring the **Claude Approvals** check, turn Approvals off, and dismiss Claude's reviews on open pull requests.